**`insert` versus `str_replace`: how each finds its spot**

`insert` and `str_replace` both modify a file through Claude's text editor tool (`str_replace_based_edit_tool`, Messages API), but they locate the edit differently. `insert` works from a number: `insert_text` is placed after the line given in `insert_line`, and no existing string has to be matched. `str_replace` works from content, finding the edit by the exact text in `old_str`.

```json
{"command": "insert", "path": "primes.py", "insert_line": 18, "insert_text": "    # test each candidate\n"}
```

This input adds a comment after line 18 without quoting anything from the file.